An administrator with just one skill to hand out can upload that skill on its own, because Claude for Government turns it into a plugin and names it after the `name` in `SKILL.md`. The upload goes through **Add plugins** on the **Plugins** card and takes a zipped skill folder or a `.skill` file. If edits are needed first, unzip the `.skill` file, make the changes, then compress the folder containing `SKILL.md` into a zip.